**The single stdin check in `ant`**

The stdin check in Anthropic's `ant` CLI for the Claude API happens once, with a wait of at most 10 ms. If nothing has arrived by then, stdin is not read at all. That makes these two forms, which take a body from a running command, unsafe:

```sh
cmd | ant ...
ant ... < <(cmd)
```

After a miss, the result depends on what the request lacks. With a required field absent, `ant` usually stops with a `Required flag` error. With none absent, it sends the request minus the body and prints no warning.